"Can it change anything, or can it only watch?" A developer on a real estate listing tool asks this about the SDK hook a colleague recommended. He needs more than a log: sometimes he wants to send a different request from the one the calling code built, and sometimes to hand back a different response.

Middleware in the Anthropic SDK, which is code placed between the SDK and its HTTP client, has both powers in both directions. On the way out, each middleware can inspect the request or replace it. On the way back, it can inspect the response or replace it.

In the Python SDK, the middleware forwards a request with `call_next(request)`. To substitute a request, he passes the replacement to `call_next`. To substitute a response, he returns the replacement from the function. A middleware that only observes forwards the request it received and returns the response it got.